To record how an in-house lawyer handles deals, the corporate-legal plugin in Anthropic's claude-for-legal repository sets aside roughly 4–6 minutes of its setup interview. That time goes to deal posture, the structure of diligence, the format of issues memos, sell-side details, and the way the closing checklist and deal team briefings are run. Whatever is learned ends up under `## M&A` in the plugin's config file. Users who do not select M&A during module selection skip this part entirely. The cold-start-interview skill labels it Part 2M, the M&A module.